A business owner who wants a working site at a public link, rather than a design mock-up or a file of code, can get one from a single sentence describing the business. The Claude marketplace plugin that offers this is Instant Website by WeInc. Its listing describes the output as "a real website on the internet: a live link anyone can visit, not a mock-up or a code file."